**Comparing a lost grant, a flat year and slight growth**

An organization at risk of losing a grant can see three futures with a single chat message to Claude. State the risk ("We might lose our $400K federal grant next year") and the budget ("about $2.1M: Roughly 60% programs, 25% ops, 15% fundraising"). Then request three scenarios side by side, covering grant lost, flat and a bit of growth. Add that you want to flip between dollars and percentages and to get a one-line meaning on clicking a scenario. Together these parts form a working prompt for Claude's budget scenario comparison.